**Is prompt caching limited to five minutes on Anthropic-managed Claude on Google Cloud?**

No. Five minutes is only the default. Claude Models on Google Cloud (Anthropic managed), the Claude API run by Anthropic and reached through a Google Cloud project, offers prompt caching with two durations: the default 5-minute duration and a 1-hour duration.

Both ways of setting up caching are supported, so you can rely on automatic caching or place explicit cache breakpoints. Cache diagnostics are available too. Prompt caching and these five sub-features carry no beta label on this offering. To see which models support them, look under **Availability** on the relevant feature page.